Lucía, a freelance web developer, keeps a custom settings file for one client and wants every session her server starts to use it. Her command fails with a complaint that a flag "is not carried over".

She placed `--settings` between `claude` and `remote-control`. In Claude Code, a global flag before the `remote-control` verb never reaches the sessions that Remote Control starts, so Claude Code refuses to start instead of dropping it. The fix is a matter of order: remove the flag from before the verb and pass Remote Control's own options after it.

```text
claude remote-control --settings <file>
```

To see which options Remote Control takes in that position, Lucía runs:

```text
claude remote-control --help
```